Privacy to one workspace is the mark of an Agent Skill that a developer uploaded and manages through the Skills API; the Claude API calls it a custom Skill. Openness to every user is the mark of the other kind, which needs no upload because Anthropic builds and maintains it; these pre-built folders of instructions, scripts, and resources are the Anthropic Skills.